**Q: With several tabs open, do the browser tools for screenshots and page reading need a tab ID on every call? I figured they'd fail without one.**

They don't need it. In the browser toolset of the Claude Platform's beta Messages API, `read_network`, `read_page` and `screenshot` each accept a `tab_id` parameter, which is optional and may be a string or null. It names the tab to act on, and when it is omitted the tool defaults to the active tab. Supplying `tab_id` matters when the network requests, accessibility tree or viewport capture should come from some other tab. The toolset's `list_tabs` tool lists all open tabs with each one's tab_id, title and URL.